**FSIG and new Working Group incubation**

The Financial Services Interest Group (FSIG) in the Model Context Protocol (MCP) community helps incubate new Working Groups (WGs). It does so when a problem is widely acknowledged and broadly relevant, has a clear potential deliverable, and is covered by no existing WG. FSIG then gathers interest from other Interest Groups and the wider community, finds potential contributors, and assembles a clear problem statement. These support a WG proposal made under MCP group governance and the group formation rules.